**Deploying only the app and configuring it at sign-in**

Some rollouts of Claude Desktop on third-party (3P), the app's managed third-party inference setup, put nothing on devices except the app itself. Each person's configuration is downloaded at the moment they sign in with a work account, and permission policies per group of users determine what differs from one person to another. Administrators maintain the settings from a browser, in a place that Anthropic hosts. This delivery model is the Enterprise Admin Console.